**Is the ZDR exclusion for batches arbitrary?**

*Honestly curious: a batch is just a pile of Messages requests. So why is Claude's batch feature left out of zero data retention?*

The difference is timing. With the Message Batches API you submit many requests at once, disconnect, poll for status and collect results later. During that gap the server has to keep the batch's data somewhere, or there would be nothing to process and nothing to hand back. That required storage is why batch processing is not eligible for zero data retention (ZDR).

The storage is time-limited: data is retained for up to 29 days, counted from batch creation. You can also delete a batch yourself once it has finished processing.